**A Managed Agents workflow run started fine, so I assumed the server had accepted the workflow as valid. Then I got a `workflow_run.error`. How is that possible?**

A successful start doesn't settle the question. Claude Managed Agents has rules for workflows, the programs that agents write to run many agents (dynamic workflows are in beta), and the server can discover a violation after the run is under way.

When the broken rule is something other than a limit, your client gets a `workflow_run.error`, and the run can then end with `program_error`. Going over one of the server's unlisted limits mid-run produces the same event but a different ending: that run can finish with `unknown_error`.